ICD-10 Codes, Claude's connector for ICD-10-CM and ICD-10-PCS codes, is set up in different ways for organizations and for individuals. On Team and Enterprise plans, an Organization Owner navigates to Organization settings > Connectors, uses the Add button to browse all available connectors, finds ICD-10 Codes and adds it for the team. An individual Claude user opens ICD-10 Codes in the connectors directory and connects it to Claude.